A developer at a logistics firm runs an overnight agent built on the TypeScript Claude Agent SDK through a third-party provider. After a dependency update, the job began stopping for manual approvals it had never requested before. Her code had never said how tool use should be approved.

The cause was a change in version 0.3.302. When `permissionMode` was omitted, the session now started in `default` mode, which means manual approvals, in three situations: on third-party providers, with telemetry off, or on a fresh install. Earlier, version 0.3.286 had left an omitted mode to Claude Code, so sessions on third-party providers or with telemetry off started in auto mode.

To keep auto mode on 0.3.302, she passes the mode explicitly in her options:

```ts
permissionMode: 'auto'
```